**SEP-1730 (SDK Tiering) and conformance pass rates**

SEP-1730, the SDK Tiering proposal for the Model Context Protocol (MCP), depends on conformance tests, which are executable checks of the specification's requirements. As described in SEP-2484 (created 2026-03-27), Tier 1 requires a 100% pass rate and Tier 2 requires 80%. The conformance suite is the yardstick against which these percentages are measured.